**When a dropped connection or timeout ends the query**

If the connection to a Model Context Protocol (MCP) server closes or a tool call times out, the TypeScript MCP tutorial client, docs version 2026-07-28, stops working on the query and displays the error to the person at the terminal. Claude is not told about it and gets no failed tool result to act on. The rule behind this depends on the error's type: a thrown error goes back to Claude only when it is a `ProtocolError`, and anything else thrown by `callTool` is rethrown.